**What to put on your billing or integrations page**

When you want customers to pay for Claude API requests through their own Claude organization, the place to offer it is the part of your product where they already handle billing or integrations. Anthropic provides copy-ready HTML, colors and a logo for the control that goes there. It is the "Link your Claude organization" button, and clicking it starts the approval for Linked billing, which is in beta as part of Claude Platform OAuth.